**Must the loop halt the moment the budget is spent?**

*We agreed on a budget for hill-climbing our Claude app's eval, meaning repeated rounds of change and rerun. It's almost used up, the score is still rising, and there's one clear idea we haven't tested. I thought the limit was absolute.*

The budget in an eval hill-climbing loop is meant as a guide, not a hard wall. Either of your conditions, a score still on the way up or an obvious idea left untried, is reason to raise the matter as the limit approaches. Tell whoever set the budget where things stand and offer to extend it. The extension is their decision, but stopping cold without mentioning it is the wrong default.